Output-cap results for Claude Opus 5.5 date from September 19, 2026, when Anthropic ran it at its default effort, `medium`, on internal repository tasks with different per-turn token limits. At 16,384 tokens it solved 57.6% (the average of 58.2% and 57.0%) for $3 USD per attempt at list prices. At 64,000 it solved 75.6% for $4 USD. The 128,000-token run solved 68.9%. No attempt was cut off in either of those two single runs, so the cap does not explain the lower figure.